A data engineer uses zsh with a `.zshenv` file, and she runs Claude Code sandboxed. A command like `REGION=eu ./sync.sh`, which runs outside the sandbox, now stops to ask her permission. In her nightly `claude -p` script, the same command is turned down.

Both results come from one change. Claude Code 2.1.349 (December 16, 2026) changed sandboxed sessions to ask before a Bash command that sets a variable runs outside the sandbox, or to refuse it in `claude -p`. The rule applies if your shell reads a startup file, like `.zshenv`, for every command.

Her setup meets all three conditions: the command sets a variable, it runs outside the sandbox, and her shell reads `.zshenv` each time. At the terminal she reviews and answers the question. Her `claude -p` job has to account for a refusal.